A developer at a property management company is building a tenant help desk. The answers come from lease PDFs, house rules kept as text, and bulleted move-out checklists, and staff want to see which passage backs each answer.

The citations feature of the Claude API returns the passages that support Claude's claims, and it accepts three document types: plain text, PDF, and custom content. Leases fit the PDF type, house rules fit plain text, and the checklists fit custom content, which is best for lists.

Each item goes into the Messages API request as a `document` block with `"citations": {"enabled": true}`. There are two ways to deliver a document. It can sit directly in the message as base64 data, text, or a URL, or it can be uploaded through the Files API and referenced by its `file_id`. All active Claude models support citations.